At a ferry operator, a shell script that chats with a booking agent has been growing patches. One notices when the agent calls the company's own timetable tool, another restarts the listener when the connection drops, and a third filters out events that were already seen.

Those three patches mark the point where a Claude Managed Agents (beta) integration should move from the `ant` CLI to the SDK. A shell loop around `ant beta:sessions:events stream` suits interactive exploration and demos. Application code belongs in the SDK when it must:

- react to `agent.tool_use` or `agent.custom_tool_use` events,
- reconnect after a dropped stream,
- dedup streamed events against `events.list`.

Both routes reach the same API. The SDK carries the per-task calls, such as `sessions.create()`, `events.stream()` and `events.send()`, while `ant` stays useful for defining, configuring and debugging the agent itself.